`BetaManagedAgentsTextBlock` holds text in its `Text` property in the C# SDK for Claude Managed Agents (beta). When the agent writes something, the session stream delivers a `BetaManagedAgentsAgentMessageEvent`, and the text blocks are inside its `Content`. Each item of `Content` exposes its block through `Value`, so select `Value` first and then filter with `OfType`.

```csharp
switch (e.Value) // e is one item of stream.Enumerate()
{
    case BetaManagedAgentsAgentMessageEvent message:
        foreach (var text in message.Content.Select(b => b.Value).OfType<BetaManagedAgentsTextBlock>())
            Console.WriteLine(text.Text);
        break;
}
```